**Q: Basic question, sorry. How does the Claude API know who sent a request? And can a quick test call go out without any auth?**

It can't. Each request to the Claude API has to carry a credential, and test calls are no exception. That credential is how the API learns who the caller is. The caller might be a person, such as you, or it might be a service account, which is a named identity in your organization that isn't a human.

The method you authenticate with shapes which identity shows up. Signing in with the `ant` CLI makes requests come from you, while Workload Identity Federation makes them come from a service account.